Fergus installs home solar systems and dreads follow-up emails, but he dislikes messages that sound nothing like him even more.

Once his HubSpot leads are ranked, the lead-triage skill in Anthropic's small-business plugin has Claude ask, *"Draft follow-ups for any of these?"* If he says yes, Claude writes one email per selected lead in the owner's voice, based on the shared voice profile. The drafts are shown and not sent.

When no profile exists yet, the skill tells Claude to ask for three emails the owner was happy with. If Fergus declines, Claude drafts plain and neutral, says the drafts are un-voiced, and never invents a personality. If Mail is unavailable, Claude hands each draft over in chat as subject plus body for him to paste, which the skill counts as a complete outcome.